**Q: It's our bucket, so I figured I could tune it after setup: enable soft delete, add a cleanup lifecycle rule, tidy the labels. Any problem with that for Enterprise Frontier Safeguards?**

Yes. Altering what `customer-bucket-setup-gcs.tf` created for Google Cloud customer-owned storage in Enterprise Frontier Safeguards (beta) can lose data or cut off Anthropic's access to the bucket. All three of your ideas are ruled out. Avoid these changes:

- Adding a lifecycle rule that deletes objects.
- Switching versioning off.
- Editing or removing the rules, roles, grants, or labels that the file defined.
- Enabling soft delete, a retention policy, object retention, a default hold, or Requester Pays.

The bucket's own lifecycle rules already delete each object of Sealed Safety Data after it's 28 days old.